Twelve teams at a parking-payments company get their Claude GitHub access from one sync script. Eleven update without trouble; the twelfth team's setup never accepts a change, and a developer has started wrapping that call in extra retries.

Each team's access comes from a Claude Tag Bundle, which lets Claude use GitHub repositories wherever the Bundle is attached in Slack. The script uses the Claude Tag API (beta, limited to Claude Enterprise organizations) to replace each Bundle's write access list and read-only list. Some Bundles, however, can't be changed by the API at all. If the twelfth is one of them, retries aren't the fix: claude.ai is the only place to edit such a Bundle, and that includes its repositories.

The developer can drop it from the automated updates and have someone make its repository changes in claude.ai.